The `/brand-voice:discover-brand` command, which searches connected platforms for brand materials in Tribe AI's Brand Voice plugin for Claude Cowork, includes a check for users who have connected only one platform. In that case it tells Claude to warn: "Discovery works best with 2+ platforms for cross-source validation. Results from a single platform will have lower confidence scores."